Suppose you closed the **Finish webhook setup in GitLab** dialog on claude.ai without copying the token it showed. This dialog is part of syncing an organization's plugin marketplace from GitLab, through a GitLab configuration that is in public beta. Since the token is shown a single time, the fix is to get a new one, after which the previous token no longer works. The way to get a new token is to replace the marketplace's webhook.